Customer retention up 15%, and feature requests reaching deployment in 1-2 weeks where they once took 3-4 weeks, are two outcomes that an Anthropic case study reported for one company using Claude. Its team also shipped features at 3-4x its earlier rate, and its AI documentation assistant became a competitive differentiator that prospects named when choosing the platform. The company was Mintlify.